# What CLAUDE_CODE_EVEN_MORE_DANGEROUSLY_SKIP_PERMISSIONS reaches, and what it doesn't

Claude Code runs a critical-path check on removal commands. It flags an `rm` or `rmdir` aimed at a critical path (the working directory itself is one), and by default such a removal is not auto-approved even in `bypassPermissions`, the permission mode that runs almost everything unasked. Claude Code v2.1.311 and later offer an exception: launched with `CLAUDE_CODE_EVEN_MORE_DANGEROUSLY_SKIP_PERMISSIONS=1` in its environment, it lets those Bash removals run without a prompt in that mode. The cost is real, since `rm -rf ~` can execute unasked, so the variable belongs only in an isolated environment whose contents are expendable.

Its reach is limited in three ways.

The first limit is the mode. Only `bypassPermissions` itself is affected, and plan mode is not.

The second is the tool. The variable covers what the critical-path check flags in the Bash and Monitor tools and nothing beyond that. Within those tools the coverage includes commands Claude Code can't fully parse, and these also run unprompted.

The third is who runs the session. In the VS Code extension's chat panel and in the Desktop app, the variable does nothing, so `claude` has to be started in a terminal. An IDE's integrated terminal qualifies. Sessions that Claude Code launches on your behalf never receive the variable. These are background sessions, agent team teammates in split panes, and sessions created by a Remote Control server. They keep the usual prompt or denial for critical-path removals, and the way around that is to start `claude` from your own shell.